# Design note: which fields control the version of a Claude Desktop on 3P plugin marketplace

A plugin marketplace entry in Claude Desktop on 3P has several fields that touch on versions. A pin is a setting that fixes exactly which version devices get, and git and HTTPS marketplaces pin differently.

**Git sources use `ref`.** It takes a branch, a tag, or a full 40-character commit SHA, and the full SHA is the form that pins. The neighboring `path` field is about location: it gives the subdirectory containing `.claude-plugin` when that folder isn't at the repository root.

**`url` sources use `manifestSha256`.** The value is the hex SHA-256 of `marketplace.json`. If the served file has any other digest, Claude Desktop refuses it.

**`syncRef` is not a version control for devices.** On a pinned git source, it names the branch or tag where the in-app configuration window of Claude Desktop 20.24353.0 or later checks for a newer commit. Devices get the same version whatever `syncRef` says.

```json
{
  "source": "github",
  "repo": "acme-corp/claude-plugins",
  "ref": "a1b2c3d4e5f6a7b8c9d0e1f2a3b4c5d6e7f8a9b0",
  "syncRef": "main",
  "credentialKind": "userGit",
  "installationPreference": "required"
}
```

Here the commit in `ref` is what devices receive, and `main` is only where the window looks for something newer.

**Why pins matter for automatic installs.** `"auto_install"` puts every plugin on devices, later additions included, while respecting a user's uninstall. `"required"` does the installing and also blocks uninstalling and disabling. Some marketplaces need a pin for either value to work and behave as `"available"` otherwise, for example a public repository on a public host such as `github.com`. Separately, both values skip any plugin whose archive has no `sha256`.